# Choosing between two Claude Code header variables for a gateway

Two environment variables with similar names change what Claude Code sends through an LLM gateway. They solve separate problems.

**You want to spot machines with stale managed settings.** Use `CLAUDE_CODE_GATEWAY_HINT_HEADERS=1`, set in an admin source of managed settings. That setting is how a custom `ANTHROPIC_BASE_URL`, or the proxy in front of a Claude apps gateway, gets the `x-claude-code-managed-settings-checksum` header. The header carries a `sha256:` hash of the managed settings the session loaded and needs Claude Code v2.1.327 or later. The hash is sensitive, like the `managed_settings.resolved_sha256` attribute, and should not serve as a security control. To decide which host gets it under a custom base URL, define both variables in one managed settings file or MDM profile:

```json
{
  "env": {
    "ANTHROPIC_BASE_URL": "https://llm-gateway.example.com",
    "CLAUDE_CODE_GATEWAY_HINT_HEADERS": "1"
  }
}
```

**Your gateway must reshape system content.** Use `CLAUDE_CODE_ATTRIBUTION_HEADER=0`. The Claude Code CLI then omits the attribution block it normally prepends to the system prompt. Doing this at the client is better than stripping or moving the block in the gateway, as Anthropic and the cloud providers' Claude endpoints read it for attribution.

**You want more privacy.** `CLAUDE_CODE_ATTRIBUTION_HEADER` is the wrong tool. It exists for gateway and third-party caching compatibility, and a direct connection sends the full request to the Anthropic API regardless.

A value of `0` has one exception. Auto mode classifier requests keep the block when two conditions hold together: they go to `api.anthropic.com` (with `ANTHROPIC_BASE_URL` unset or naming that host, and no third-party provider selected), and the active credential isn't an Anthropic profile or federation credential.